**Getting a packaged channel running in a Claude Code session**

Using a channel that someone published as a plugin takes an install step and an enable step. A channel here means an MCP server that forwards webhooks, alerts or chat messages into Claude Code. First add the plugin with `/plugin install`. Then turn it on for each session where you want it, identifying it by plugin name and marketplace in the form `--channels plugin:<name>@<marketplace>`. A channel from your own marketplace, being off the approved allowlist, still requires `--dangerously-load-development-channels`. This research preview feature has to be enabled explicitly by Team and Enterprise organizations.